**I administer our Claude Enterprise org. I thought the only way to force someone out of Claude via script was to remove them as a member. Still true?**

No. As of November 5, 2026, the Admin API can sign a member of a Claude Enterprise (claude.ai) organization out of Claude everywhere. The capability is in beta, and the request uses a beta header.

Signing out leaves membership intact: the person stays in the organization and can sign in again. It suits cases where you want a fresh sign-in, but it won't keep someone out. There are also things the request doesn't end, so check those limits before relying on it.